**Getting a prompt on every write**

Manual mode is the setting to choose when each file write should trigger a prompt from Claude Code. Under accept-edits mode or auto mode, Claude Code does not itself block a write, so what remains is the plugin's own instruction to ask first. That instruction covers files like a skill, a new line in `CLAUDE.md`, or the report `ai-maturity-report.html`. The plugin in question is Champion Kit (`champion-kit`).